To try out automated code reviews quickly, a game developer named Tobiah copies the review script into a `tools/` folder of his own project and points it at that project. It stops at startup and prints a usage line with `reason=service-directory-inside-repository`.

The refusal is deliberate. `scheduled_review.py`, the Claude Cookbook's scheduled reviewer built on the Claude Agent SDK for Python, runs from a service directory where it keeps its session file, `.last_review_session`. That directory belongs outside the repository under review. A clean checkout or a branch switch then cannot delete the session file, and the file never appears among those the reviewer reads.

The opposite nesting is rejected too. Running `python scheduled_review.py demo_repo` from the recipe's own directory gives `reason=repository-inside-service-directory`. Tobiah moves the script to a separate location such as `/srv/reviewer` and passes his project's path as the argument.